**Q: Does it matter for web search whether our Claude deployment on Microsoft Foundry is hosted on Azure or on Anthropic?**

It does. Both hosting options list the web search tool as available in the Messages API on all models, but they differ in the restriction attached.

Microsoft Foundry hosted on Azure supports only the basic tool, `web_search_20250305`. Dynamic filtering, where Claude writes and runs code to narrow search results before they reach the context window, is not offered there. That feature arrived with `web_search_20260209`, so on Azure hosting use the basic version.

Microsoft Foundry hosted on Anthropic is listed as available for the Messages API on all models, and that listing does not carry the basic-tool-only note. Find out which hosting your deployment uses before choosing a tool version.